**Reading recording content through Zoom MCP**

Access to recording content on the main Zoom MCP server is governed by the OAuth scope `cloud_recording:read:content`. A call has to supply `meetingId`, and it may add any of five further parameters: `types`, `clip_num`, `play_time`, `raw_passcode` and `encode_passcode`. The tool catalog in the Zoom plugin's `zoom-mcp` skill (Anthropic's knowledge-work-plugins repository) assigns this parameter set and scope to `get_recording_resource`.

```text
get_recording_resource  meetingId: "MEETING_UUID_OR_RECORDING_ID"
```